Mei-Ling builds internal tools at a game studio and is writing a parser for the list of permission groups in the studio's Claude Enterprise organization. Her first attempt treated the response as a bare array and failed on the opening brace.

The Claude API's List RBAC Groups endpoint, `GET /v1/organizations/rbac_groups`, returns an object with three top-level fields. The groups themselves sit in `data`, an array of `RBACGroup` objects. Beside it are `has_more`, a boolean that tells whether more results exist in the requested page direction, and `next_page`, a string or null that carries the token for fetching the following page.

Her fix is to loop over `data` and to read the other two fields for paging. She also makes the `next_page` field nullable in her types, because it can be null. This API is available to Claude Enterprise organizations only.